Tracing why Claude Code loaded a particular instruction file is possible from the input of an `InstructionsLoaded` hook, the event for `CLAUDE.md` and `.claude/rules/*.md` loads. For an `include` load, the instruction file that pulled it in is given in `parent_file_path`. For a lazy load, the file whose access set it off is given in `trigger_file_path`. For a `path_glob_match` load, and only for that kind, the patterns from the `paths:` frontmatter are given in `globs`.